Two engineers on a platform team disagree. One wants the components beneath their AI agents to update themselves without waiting for a person. The other insists that nothing should be deployed until its origin has been cryptographically checked. Each believes the other's rule cancels their own.

According to Anthropic's "Zero Trust for AI agents" guide, both can have their way. It tells organizations to treat "auto-update on" and "verify signatures before deployment" as complementary, not contradictory. The signature check decides what gets through, so a human approval step is not needed to hold back trusted updates.

In practice the rule has two halves. Signed updates from a trusted supplier should flow through automatically. Unsigned changes should be rejected outright. The guide applies automatic updating to components where the risk of an automated update causing an outage is acceptable.